A quant wants to open the raw peer data behind an earnings preview in a spreadsheet and asks where it is kept. In Phase 3 of the `earnings-preview-single` skill (S&P Global plugin, anthropics/financial-services), Claude is told to append raw data to a CSV file immediately after each tool call returns. Four files sit in `/tmp/earnings-preview/`, with these headers:

```
prices.csv:           ticker,date,close,source
peer-eps.csv:         ticker,period,diluted_eps,source
peer-market-caps.csv: ticker,market_cap,retrieval_date,source
consensus-eps.csv:    ticker,period,consensus_mean_eps,num_estimates,source
```

`prices.csv` has one row per ticker and date, `peer-eps.csv` and `consensus-eps.csv` have one row per ticker and period, and `peer-market-caps.csv` has one row per ticker. The skill gives its reason for writing after every call: it protects the data from context window compression. Claude must read all the files back before generating the HTML report.